A required GitHub check is satisfied by a neutral conclusion and by a skipped one, since GitHub treats each as passing. Those are the two conclusions that Claude's managed Code Review service gives its check run: neutral, or skipped following some pushes where the earlier review's result is kept. The check run in question is named **Claude Code Review**.